"Skip all permissions" is a permission mode of the Claude for M365 add-ins for Excel, PowerPoint, Word and Outlook. It does not remove every approval request. In this mode `execute_office_js`, the tool that runs a script Claude wrote, can still ask before a mailbox search the user has not yet allowed or before a step the add-in treats as a security risk. Outlook's `set_appointment_recurrence` and `update_writing_style` can still ask before they write. Their `agent.tool_execution` spans usually carry `tool.accept_decision` `auto_accept` in this mode, a value set when the tool starts.